The address format rules of the Claude for M365 add-in decide whether it accepts the address of a custom OpenTelemetry collector. If the add-in refuses the address, it sends no traces and no logs. Nothing goes to the custom collector, and the add-in does not fall back to Anthropic's collector either.